A backend engineer named Tomás is finishing a Model Context Protocol (MCP) server for his company's inventory system. He wants to know which of his responses must tell clients how long they can be kept, so he does not miss one.

Under the MCP specification version 2026-07-28, servers must include caching hints (the `ttlMs` and `cacheScope` fields) on results with `resultType: "complete"` from six operations:

* `server/discover`
* `tools/list`
* `prompts/list`
* `resources/list`
* `resources/templates/list`
* `resources/read`

One case works differently. When his server answers with an interim result whose `resultType` is `"input_required"`, as happens in multi round-trip requests, that result is not cacheable and carries no caching hints. Tomás therefore adds the hints to the complete results of those six operations and leaves them off interim results.